During a rollback of self-hosted Claude Managed Agents, an error may tell you to delete a credential. Don't follow that instruction for the credentials recorded before the rollback began. Those are the active workload authorization grant (beta) credentials, of type `wag`, whose records were saved from the API. Keep every one of them in place, along with its vault.